**Listing the hold messages for our alert runbook**

*Which texts can `RefreshOnHoldError` contain in the Python Linked billing refresher? Any of them retryable?*

None permits resending the refresh token, because that can end the customer's link, so don't catch the error to try again. In the sample for Linked billing (Claude Platform OAuth, beta), each message begins `Connection {connection_id} is on hold.` and then gives one cause:

- "Reason: " plus the stored hold reason, `lost` or `invalid_grant`, when the record was already held
- "A refresh got no usable answer."
- "Two refreshes got no answer."
- "The second refresh failed."
- "The refresh returned invalid_grant."
- "The refresh succeeded, but the new tokens could not be saved."

For the last cause, the error's `new_tokens` attribute holds the unsaved tokens, and the fix is to store them.